**Q: I own a small business and I see two Intuit listings for Claude, Intuit Accountant Suite and Intuit QuickBooks. I'm guessing the QuickBooks one is mine?**

That guess is correct. The Intuit Accountant Suite listing in the Claude marketplace directs anyone running a small business to use the Intuit QuickBooks connector instead. The difference is the audience: the Intuit Accountant Suite connector is built for accountants, specifically accounting and bookkeeping firms that work on QuickBooks client books. Its listing also says the connector will include new features built explicitly for accountants, which will be rolled out across the beta. Those accountant-specific features are described as upcoming during the beta period.